**Fix it, wait, or escalate: a triage table for ZDR enrollment on Amazon Bedrock**

When you enroll an AWS account to offer zero data retention (ZDR) to end customers on Amazon Bedrock, some obstacles are yours to clear and others need the Anthropic account team.

| What you see | What to do |
| --- | --- |
| The console's **Trusted access programs** page lacks the program, the **Request access** button or the **Opt in** button. | Switch to the AWS CLI, which is also the route for many accounts. |
| `aws iam enable-outbound-web-identity-federation` returns `FeatureEnabled`. | Carry on, because federation is already turned on. |
| `start-trusted-access-program-account-application` returns `ResourceNotFoundException`. | Give the account team the AWS account ID. AWS doesn't offer the program to that account. |
| The account is linked to another organization that holds your user profiles. | Request access in AWS again and sign in to that organization. |
| The account is linked to another organization without your user profiles. | Contact the account team. |
| The Verification Portal shows no terms. | Contact the account team. |
| The terms were accepted minutes ago and the account isn't approved. | Wait, since approval can take a few minutes. |
| Approval has taken over an hour. | Contact the account team. |
| The account serves Claude Fable. | Tell the account team and hold the opt-in until they reply. |

The approval in these rows is Anthropic's decision on the AWS account, and opting in depends on it. Checking and marking eligible end customers is a different step.

Claude Fable needs a second escalation after the opt-in. The retention mode `none` can block it, so on an account or project that serves Claude Fable you keep the mode unchanged and contact the account team.